`get_drilldown_data` is one of the tools of the Cube MCP server, which connects Claude to Cube, a financial planning and analysis platform. According to the Cube Software listing in the Claude marketplace, people using the server in Claude can trace a figure to its origin by drilling from any number to the transactions behind it.